# The life of a thinking block across three cached requests

A thinking block is content that Claude generates when thinking is enabled. Following one through a tool-use conversation on the Claude Messages API shows how it relates to prompt caching.

It begins as output. A user asks about the weather in Paris, and the first response contains the thinking block and a `tool_use` block.

It enters the cache on the second request. The application resends the question and the assistant turn, then adds a `tool_result` carrying the cache breakpoint. Provided the prompt meets the model's minimum cacheable length, the entry covers the question, the thinking block, the tool call and the result. The second thinking block and the text that Claude generates in reply are excluded, since a request caches what it sends.

Its fate on the third request depends on the model, if the user now types ordinary text. Claude Opus 4.5 and later Opus models, Claude Sonnet 4.6 and later Sonnet models, Claude Haiku 5.5, and all Claude Fable and Claude Mythos models keep the block by default. It stays in context and in the cached prefix. Any other model removes every earlier thinking block at that point, and the cache is invalidated.

Rewriting history poses a separate hazard. On models with preserved thinking, a request that passes thinking blocks back can receive a 400 error if the tools, the system prompt or an earlier message has been edited. On a supported model, appending a mid-conversation system message (`{"role": "system"}`) makes an instruction change with no such edit.